When the assistant creates a file through tool use, Anthropic's Compliance API makes it reachable under a dedicated path within the chats endpoints. Its binary content is fetched with "Download a Claude-generated file", and its metadata with "Get Claude-generated file metadata". Both are GET requests keyed by the `{claude_gen_file_id}` path parameter:

```http
# binary content
GET /v1/compliance/apps/chats/generated-files/{claude_gen_file_id}/content

# metadata
GET /v1/compliance/apps/chats/generated-files/{claude_gen_file_id}
```